A strict parser at a radio broadcaster accepts only the Claude product names it already knows, and it has begun rejecting report rows with an unfamiliar one.

The value is `chat_cowork_unified`. It stands for Chat and Cowork unified, which brings Cowork's features into claude.ai chat. The Claude Enterprise Analytics API reports most activity in this experience under that product value instead of under `chat` or `cowork`, so discarding those rows drops real usage.

The developer should add `chat_cowork_unified` to the accepted names. In user activity and in skill, connector, and plugin usage, the same activity appears in an object named `chat_cowork_unified_metrics`, which the parser also needs to read. That object should be optional in the schema, because deployments that do not offer Chat and Cowork unified leave its fields out of the response.